Priya builds mobile apps for a tutoring company and has been asked to let students join video lessons from inside the company's React Native app. She knows which calls exist but not the order to make them in.

The Zoom plugin for Claude, a partner-built plugin in the anthropics/knowledge-work-plugins GitHub repository, recommends this runtime flow for the Zoom Meeting SDK in React Native:

1. Bootstrap the app and wrap the tree with `ZoomSDKProvider`.
2. Run `initSDK` once, with `jwtToken`, `domain` and logging options.
3. Check `isInitialized()` before meeting actions.
4. Call `joinMeeting` for a participant, or `startMeeting` for a host, who needs a ZAK.
5. Let the native Meeting SDK UI and session run.
6. Call `cleanup()` on app shutdown or logout.

Priya's students are participants, so their path through step 4 is `joinMeeting`.